**Q: I have a plain chat app built with the Anthropic Python SDK, with no tools at all. Long conversations keep growing. How do I shrink the history?**

Compact it yourself. Compaction means replacing the conversation so far with a summary of it. The SDK's `compaction_control` parameter works with `tool_runner` for agentic workflows with tools, so a chat without tools needs a manual loop. The Claude Cookbook guide "Automatic context compaction" (November 24, 2025) gives five steps:

1. Count tokens after each response.
2. Compare the total with a threshold.
3. When it is exceeded, ask Claude for a summary.
4. Replace the whole message history with that summary.
5. Let the next user message build on the summary.

On Opus 4.6, the guide recommends server-side compaction, which manages context without SDK-level configuration.